Giving each comment its own label lets several comments share one moderation prompt for Claude while staying distinguishable. In the Python batch moderation pattern, `enumerate(messages)` supplies the index that serves as the label, and a two-item batch ends up in the prompt looking like this:

```
<messages>
<message id=0>First comment</message>
<message id=1>Second comment</message>
</messages>
```

The inner lines come from `"\n".join([f"<message id={idx}>{msg}</message>" for idx, msg in enumerate(messages)])`. The per-item wrapper is the XML-like `<message id=...>` tag, and the outer container is `<messages>`.